**Q: My phone is gone, and so is the passkey I used for Claude's saved logins. Is "Start over" all I need to do?**

There is one more step. Go to Settings > Account and log the lost device out, because it may still be able to use your saved logins, the website credentials Claude uses to sign in for you. "Start over" deals with the passkey: it deletes the logins locked with that passkey and can't be undone, so check your other devices for the passkey before selecting it. Your accounts on the websites aren't affected, and Claude may stay signed in where it already is. Saved logins are a beta feature rolling out gradually on Pro, Max, and Ultra plans in the US.